A procurement form lands on a developer's desk at a ski-resort operator. Before added safeguards go on the internal Claude lift-scheduling helper, the form wants three answers: release stage, governing contract and price.

For Enterprise Frontier Safeguards (EFS) on Claude Platform, the release stage is beta. The feature is offered under the operator's agreement with Anthropic, such as the Internal use only terms, the Commercial Terms of Service and the Service Specific Terms. Anthropic's own charge for EFS is nothing.

The price line still needs a note. The cloud provider that hosts the operator's bucket and keys bills for storage, reads, writes and key operations, and for network transfer where it applies. The developer lists those items as cloud provider costs.